Picture a workflow on the Claude API where each step involves prolonged thinking and the cached prompt is meant to be reused at the next step. A step of this kind can run beyond the five minutes that the shorter prompt cache lasts. To keep getting hits from one long-thinking task to the next, the developer chooses the 1-hour cache duration.